**I thought pairing Claude Tag only hooked up the channel I'm testing in. How do I keep it to just that one?**

Pairing applies to the entire Slack workspace, not one channel, so the restriction is a separate step after launch. To limit Claude Tag (Claude working in your Slack channels) to the pilot channel, follow the docs' steps for limiting it to specific channels. Wherever they say "Respond in all channels," use the `Enable Claude Tag in Slack` switch on the Slack page.

Read the text under that switch first. If it says "Off: Claude stops responding in channels," this method won't work for limiting Claude Tag. In that case, use blocked channel patterns to keep it out of specific channels.